Submitting connectors for review in the Claude Console isn't possible for every organization. For sign-up from your connector, a beta feature that shows **Continue with Claude** in a Claude dialog box when people add your connector, the Console route is closed to organizations with certain data settings. If you can't submit, check whether your Console organization has a setting such as a customer-managed encryption key, HIPAA readiness, or zero data retention.